**I'm new to Claude plugins. What sort of request is the certificate-maker part of Certificate Maker meant for, and can it handle just one award?**

A single award is within its scope. The certificate-maker component is one of the two items included in the Certificate Maker plugin in the Claude marketplace. Its description says to use it "when someone wants a certificate, an award or a diploma to print, a single one or one for each name on a list". That covers three kinds of printed document, and it covers both a lone recipient and a whole group. The examples given in the description include an award for a sports team, a school class or a medal ceremony.